Some Claude Code plugins offer agents that users call manually, each with a clear job that doesn't overlap with the others. One file per job in the `agents/` directory suits that case: `code-reviewer.md` reviews code, `test-generator.md` generates tests, `documentation-writer.md` writes docs and `refactorer.md` refactors code. In `component-patterns.md`, a reference in the plugin-structure skill of Anthropic's plugin-dev plugin, this pattern is called role-based organization.